A saved SMS or email template in GoHighLevel can be located, completed with a single customer's details and displayed for the user to see before anything is sent. Sending follows only after approval. Within MakeBox's Conversations & SMS for GoHighLevel plugin on the Claude marketplace, the skill responsible for this sequence is `use-message-templates`.